**I'm auditing an old service that uses Anthropic's Java SDK, and I need to know what 1.1.0 actually introduced, especially around parsing responses.**

Anthropic Java SDK 1.1.0, released on 2025-04-03, made two deserialization changes: datetime deserialization became more lenient, and union deserialization became more robust. On the API side, the release extracted ContentBlockDelta events into their own schemas, so check any code in the service that handles those events. The client also gained an enum validation method, and the release exposed a setter and a getter for the request body.